An electrician's load calculator, written in PHP, should always have a stronger model look over a panel upgrade request. Asking for that in the system prompt works only some of the time.

The review step is the advisor tool on the Claude Messages API (beta, header `advisor-tool-2026-03-01`), where an executor model consults an advisor model. A call can be forced on a request through `tool_choice`, spelled `toolChoice` in the PHP and Java SDKs and `ToolChoice` in C# and Go, with this value:

```json
{"type": "tool", "name": "advisor"}
```

Two cases return `400 invalid_request_error`. One is an executor model that rejects forced tool use. The other is a request using manual extended thinking (`thinking: {type: "enabled"}`) rather than adaptive thinking. When either applies, prompting for the call is the alternative, and a prompt does not guarantee one.